The discover-brand skill in the Brand Voice plugin tells Claude what to do once the discover-brand agent returns from its search: present the discovery report to the user with a summary. That summary covers the total sources found and analyzed, the key brand elements discovered, any conflicts between sources, and open questions requiring team input.